**Help, I think I broke my MCP tutorial weather server! I asked Claude for Desktop about alerts and got "No active alerts for" followed by the state. Which part of my code is buggy?**

This message doesn't point to a bug. In the weather server from the MCP "Build an MCP server" tutorial, "No active alerts for [STATE]" is not an error. It means only that the state you asked about has no current weather alerts.

To see the `get_alerts` tool return actual alerts, ask about a different state or check again during severe weather. Stick to US states, because the data comes from the US National Weather Service and queries work only for US locations.